**Reply to a developer: "I set `top_k` on Claude Haiku 4.5. Is my text unmarked now?"**

Hello Tomas,

You wrote that your summarizer calls Claude Haiku 4.5 through the Claude API with a non-default `top_k`, and you asked whether the summaries have lost Anthropic's text watermark, the mark carried by text that supported Claude models generate.

They may have, but it isn't certain. On Claude Haiku 4.5, a request with a non-default value for `top_k` might come back as text without the watermark. A non-default `temperature` or `top_p` has the same possible effect, and the behavior is shared by Claude Sonnet 4.5, Claude Sonnet 4.6, Claude Opus 4.5, Claude Opus 4.6, and Claude Opus 3 (model access on request). The operative words are "might not": the output might not carry the watermark. You can't conclude that every summary is unmarked, and you can't count on any of them being marked. Since you need the watermark, leave all three sampling parameters out of your requests.

Deleting `top_k` from your own code may not finish the job. You mentioned that a client library builds the calls, and a library or framework might supply `temperature`, `top_p`, or `top_k` without your having typed them. Look at the request body that the library really sends, along with its settings, before you treat the summarizer as fixed.

Your last question was whether the watermark covers the other platform your team is considering. The support article "How Claude marks AI-generated content" on support.claude.com lists the covered models and platforms, so check there. If you want background reading, Anthropic's "How Claude's text watermark works" is on anthropic.com.

Best regards,
Mirela